**My JetBrains IDE is on Windows, but Claude Code is installed inside WSL. How do I change what the plugin launches?**

Use the **Claude command** setting. The Claude Code JetBrains plugin is configured under **Settings → Tools → Claude Code [Beta]**, and that field holds a custom command for running Claude. For WSL (Windows Subsystem for Linux), enter:

```text
wsl -d Ubuntu -- bash -lic "claude"
```

Swap `Ubuntu` for the name of your own WSL distribution if it differs.

The field isn't limited to WSL. Other valid values include the plain command, a full path to the executable, or an `npx` invocation:

```text
claude
/usr/local/bin/claude
npx @anthropic-ai/claude-code
```

Enter just one of those. A full path is the choice when `claude` is installed somewhere the IDE can't find.